**Allowing 10 minutes to answer an MCP server's question in Claude Code**

Ten minutes is written as 600000 here, because the limit is counted in milliseconds. That matters when an MCP server asks a question through elicitation (a request for input during a tool call) in Claude Code's non-interactive mode and the call's time limit ends before the answer arrives. To extend the time available, edit the server's configuration entry and give it a longer `timeout`, for example `"timeout": 600000`.